For a small organization, a single bad performance record shuts many doors, and they stay shut for years. Later awards are won on past performance, so poor delivery on one award harms the very asset that future bids depend on. That is why the grant and RFP writing skill in Anthropic's small-business plugin, grant-rfp-writer, warns against winning work that the organization is unable to deliver.